The launch checklist for a warehouse shift-scheduling assistant has one blank line: what should happen if the app alters chat history that Claude's earlier reasoning depended on? The developer planned to accept whatever the Claude API does by default.

That choice belongs in `prefix_mismatch_behavior`. It governs preserved thinking's prefix check, which verifies that the conversation before a replayed `thinking` block is unchanged. Defaults differ by model and by surface, so an unset field does not give one dependable behavior.

Production code should set a value explicitly. `"error"` makes edits loud, as a 400. `"drop_block"` drops the affected blocks and needs `adaptive` thinking. The team then monitors the outcome: either the 400s or the mismatch entries. For the entries, requests should carry the beta `thinking-binding-controls-2026-08-01`, since without it there is no `input_transformations` in the response and drops go unseen.